Higher standard rate limits on the Claude API do not bring a different token price. An entry-level account, a growing application and a production workload all pay the published model rates, and what separates them is how many requests they can make. These three levels are the Start, Build and Scale usage tiers. When even Scale is not enough, or custom pricing is wanted, Anthropic's sales team is the contact.